# Zero Data Retention for Claude Code: an overview

Zero Data Retention (ZDR) is an arrangement that changes what Anthropic keeps from a Claude Code session. With ZDR enabled, the prompts a developer sends and the responses the model returns are processed in real time, and Anthropic does not store them once the response has been delivered. One exception remains: data can be kept where that is needed to comply with law or combat misuse.

## Who can get it

ZDR for Claude Code is offered to qualified accounts on Claude for Enterprise. Buying the standard Claude for Enterprise plan does not include it, and there is no switch for it in admin settings. Anthropic enables it separately, so the first step is to contact Anthropic sales or the organization's Anthropic account team and confirm eligibility.

## What administrators have alongside it

An enterprise customer that runs Claude Code under ZDR on Claude for Enterprise also has access to four administrative capabilities:

- cost controls per user
- the analytics dashboard
- server-managed settings
- audit logs

## Where it applies

The arrangement is limited to Anthropic's direct platform. Claude can also be deployed on Amazon Bedrock, Google Cloud's Agent Platform, or Microsoft Foundry, and ZDR for Claude Code on Claude for Enterprise does not reach those deployments. Customers who run Claude there should consult the data retention policy of the platform they use.